**Keeping track of work in the background**

A backend engineer at a translation agency is building a status page for project managers. Their agent is about to handle large batches of documents by dispatching many other agents, and the work happens out of sight. She needs to know where news of it arrives.

For dynamic workflows in Claude Managed Agents, a beta feature announced on October 9, 2026, the answer is the session's event stream. In a dynamic workflow, the agent writes a program that sends many agents out in phases and merges their results, and the server runs that program in the background as a workflow run. Each run reports through events named with this pattern:

```
workflow_run.*
```

Those events appear on the event stream of the session. Her status page can therefore read that stream and pick out the events whose names begin with `workflow_run.` to follow each run.